**Reading the files Claude found by pattern (TypeScript Agent SDK)**

After Claude looks up files by glob pattern, an application on the TypeScript Agent SDK gets the matching paths as a string array ordered by modification time. That array is `filenames`. The result also includes the numbers `durationMs` and `numFiles` and the boolean `truncated`. Three more fields may be absent: `stoppedByMessage` (Claude Code v2.1.354 or later), plus `totalMatches` and `countIsComplete` (both Claude Code v2.1.191 or later). The tool doing the lookup is named `Glob`, and its result type is `GlobOutput`.